**How the MCP Registry divides security work**

The MCP Registry is the official centralized repository of metadata for publicly accessible Model Context Protocol (MCP) servers. It is currently in preview, so breaking changes or data resets may occur before general availability. An entry in the registry describes a server: its unique name, where to locate it, and how to run it. The code and binaries are hosted elsewhere, for example as a package on npm.

Security responsibilities follow the same split. The MCP Registry concentrates on two jobs, namespace authentication and metadata hosting. For security scanning of actual server code it relies on the broader ecosystem, and it delegates that scanning to two parties: the underlying package registries and downstream aggregators such as MCP server marketplaces.

Package registries are the first of these parties. npm, PyPI, Docker Hub and other package registries perform their own security scanning and vulnerability detection. Suppose a `weather-mcp` package is hosted on npm and the MCP Registry maps the server "weather v1.2.0" to `npm:weather-mcp`. The registry holds the mapping, and scanning the package itself falls to npm.

Namespace authentication is the check that the registry keeps for itself. Server names follow a reverse DNS format, such as `io.github.username/server` or `com.example/server`, that ties them to a verified GitHub account or domain. A publisher must prove ownership of the namespace through a GitHub, DNS or HTTP challenge, which prevents arbitrary spam submissions. A verified namespace shows that a server comes from its claimed source. It is a statement about who published the entry, which is a different question from whether the code has been scanned.